**Holding a secret changes how CloudTrail classifies an agent action**

Claude Managed Agents actions on Claude Platform on AWS do not all share one AWS CloudTrail class, and secrets mark the dividing line. Where credentials or signing secrets are held, default-on audit logging is a benefit, so CloudTrail assigns the control-plane class, Management events. That covers the actions for vaults (vault credentials) and for webhooks (webhook signing secrets). The remaining Claude Managed Agents actions fall in the high-volume, data-plane class, Data events.